To see whether designed miniproteins resemble proteins that have been given to patients, a reviewer needs a list of such proteins with public sequences. Four on one such list are antibody Fv constructs, meaning variable regions only: atezolizumab, durvalumab, avelumab and BMS-936559. Caplacizumab counts twice, once bivalent and once as one single domain. The remaining ten are ozoralizumab, vobarilizumab, KN035, brolucizumab, anakinra, aprotinin, desirudin, ecallantide, Neoleukin-2/15 and taldefgrobep alfa's adnectin domain. Together these are the 16 marketed or clinical references in the Binder Gauntlet back-tests developability panel.